Mei's back-office app stores a copy of each user profile's standing in a program, and a nightly job re-checks every profile in her Claude API organization to catch the few that changed. She would prefer to be told which ones to look at.

The Claude API's beta webhooks include `BetaWebhookUserProfileProgramStatusUpdatedEventData` for a program status update. With placeholder values, its data looks like this:

```json
{
  "type": "user_profile.program_status_updated",
  "organization_id": "...",
  "user_profile_id": "...",
  "id": "..."
}
```

Here `user_profile_id` is the user profile that triggered the event, and it is the field to read, since `id` is deprecated. The status value itself is not among the fields, so Mei's handler flags that profile's stored copy for a refresh. This type has no `workspace_id`, so her validation cannot demand one.